Getting a finished deliverable out of a Claude Managed Agents session, a beta feature, starts with the session's ID. Passing it as `scope_id` to the Files API list call returns the files that session produced, and each one's ID can be used to download it. This Python SDK code saves the first listed file, assuming one exists:

```python
files = client.beta.files.list(scope_id=session.id, betas=["managed-agents-2026-04-01"])
client.files.download(files.data[0].id).write_to_file("/tmp/output.txt")
```

Inside the sandbox, the agent writes these deliverables to `/mnt/session/outputs/`.